# Checklist: lines to search for before an old prompt runs on Claude Opus 5

Open the system prompt that was tuned for Claude Opus 4.8 and look for the five patterns below. Anthropic measured each one on Claude Opus 5 in August 2026, using 44 support tickets with deterministic grading and adding one pattern at a time to an otherwise clean prompt. The patterns fall into two groups, because some inflated the cost and others lowered accuracy.

**Lines that raised cost on Claude Opus 5**

- [ ] An instruction to "verify twice." Deleting it brought the cost per ticket down by a third.
- [ ] An instruction to "be maximally thorough." Deleting it saved nearly as much.

**Patterns that lowered accuracy on Claude Opus 5**

- [ ] The retired thinking setting, carried over from the older model.
- [ ] Rules that contradict one another.
- [ ] A hand-rolled scratchpad, written into the prompt by its author.

Taking out any one of these last three restored between 7 and 11 points of accuracy.

**What skipping the checklist cost.** Averaged over the test prompts, Claude Opus 5 handled the tickets no more and no less accurately than Claude Opus 4.8 had, while the cost per ticket was 36% higher. A team that tracks only resolution rate would see a clean upgrade in that situation and miss the extra spend, so record cost per ticket next to accuracy both before and after each deletion.

The figures describe one support-desk workload, so rerun your own tickets after editing the prompt.